**After a user clicks "Allow" on Zoom's consent screen, I only have about five minutes to use the code I get back. Do I have that right?**

Yes. The authorization code, a temporary code that Zoom issues when the user clicks "Allow", has a lifetime of 5 minutes, according to the Zoom plugin's token-lifecycle guide in anthropics/knowledge-work-plugins. Within that window your app exchanges the code for an access token and a refresh token. If the code is not exchanged within 5 minutes, the result is error 4733 "Invalid authorization code", and the user must re-authorize your app.